**Q: We'd like to start pulling Claude Code transcripts. Is there a special transcript credential to request, or will the Compliance Access Key we already have do?**

No new kind of credential is involved. Retrieving session transcripts through Anthropic's Compliance API works with your existing Compliance Access Key. Check that the key carries the relevant scope, since a key's type and scopes determine what it reaches.

That key type is mandatory here. Listing the sessions your users run in Claude apps and agents, such as Cowork and Claude Code, requires a Compliance Access Key, and so does fetching their transcripts. An Admin API key, the other key type for the Compliance API, can query the Activity Feed but won't get you sessions. The session endpoints also serve Claude Enterprise data only. Send the key in the `x-api-key` header to `https://api.anthropic.com`, along with `anthropic-version`.